Deleting the read-only copy of a moved project in standalone Claude Design is open to the project's owner, and it leaves the artifact in Claude unaffected. The deletion also removes everyone's chats and comments in the copy, along with any files that didn't move. It can't be undone, and the project can't be moved to Claude again later.